**Hi! My Go tool rewrites product titles with Claude Sonnet 5.6, which is hardly deep work. With earlier models I'd just turn reasoning off for jobs like this. What do I reach for now?**

Reach for the effort setting. Claude Sonnet 5.6 always thinks, and so do Claude Opus 5.6 and Claude Opus 5.5, so there is no off switch on these models. A request that sends `OfDisabled` in the thinking union gets a 400 error at every effort level.

In the Anthropic Go SDK, thinking depth on these three models is controlled by `Effort`, which sits under `OutputConfig`. Leave `Thinking` unset and lower `Effort` wherever you would once have disabled thinking. The default effort on Claude Sonnet 5.6 is `medium`, so that is your starting point if you have never set it.